**When to stagger heavy Claude Tag use**

Staggering heavy use and contacting the account team about limits are the two options for an admin, meaning the person who manages the organization's Claude account at claude.ai, when sustained traffic exceeds the organization's rate limits. An occasional rate-limit notice in a single Slack thread calls only for a retry. The sign of the sustained problem is Claude Tag posting "I hit API rate limits" constantly and across channels.